**Accepting a subtask list in three different shapes**

A fan-out tool works more reliably if it tolerates several input shapes: a real array, that array serialized into a single JSON string, or plain text with one subtask per line. Anthropic's Python example of an orchestration mode for the Claude API, which runs `claude-opus-5-6` and delegates to parallel subagents through a custom Workflow tool, handles all three. It attempts JSON parsing, falls back to line splitting (or to a single-item list if no newline exists), returns an empty list for anything that still isn't a list, and discards blanks and non-strings. The helper responsible is `normalize_subtasks`.

```python
if isinstance(raw, str):
    try:
        raw = json.loads(raw)
    except json.JSONDecodeError:
        raw = raw.splitlines() if "\n" in raw else [raw]
if not isinstance(raw, list):
    return []
return [task.strip() for task in raw if isinstance(task, str) and task.strip()]
```